**Q: I'm on Claude Max and want just my sister and one friend to see an artifact I built. The "Who has access" menu doesn't seem to have a "specific people" choice. Am I missing something?**

You aren't missing anything. On Pro, Max, and Ultra plans, **Who has access** offers two choices for an artifact: "Only you" and "Anyone with the link." Neither one names individual people.

To let in particular people, invite them by email from the artifact's Share menu, a feature that's in beta on these plans. An invitation works only for the person you send it to, so invite your sister and your friend separately, using the addresses they sign in to Claude with.